**Claude Code debug log: `past the limits of the band`**

Finding this text in the debug log means that the rows mods draw in the band, the area above the prompt, together exceed a limit. The rows share one tree's limits rather than each having limits of their own. If your mod's row is missing, start a session with `claude --debug` and search the log for the phrase. When it is there, draw a smaller tree in your mod, or ask the authors of the other mods to shrink theirs.